**Briefing: What Anthropic's Education Offerings Include**

Anthropic's Education resources page on claude.com covers how schools, teachers and students work with Claude. Its three posts describe what comes with each of three offerings.

**For K-12 teaching.** Claude for Teachers, the offering for U.S. K-12 schools and districts, comes with premium Claude capabilities. Anthropic gives two examples. One is a set of teaching skills grounded in learning science. The other is a direct connection to academic standards, which covers all 50 U.S. states.

**For campuses.** Claude for Education, the higher education version of Claude, had three elements at launch. The first was Learning mode. The second was campus-wide access at Northeastern University, at Champlain College and at the London School of Economics and Political Science. The third was a group of new programs for students. The post "Introducing Claude for Education" announced all three.

**For people learning to use AI.** Claude Academy has AI use itself as its subject. According to Anthropic, it supplies users with the educational tools they need in order to learn to use AI effectively. Anthropic also says that the way the company itself approaches teaching and learning influenced how Claude Academy was developed.

Each feature belongs to a particular product. The state standards connection and the learning science teaching skills are listed for Claude for Teachers, while Learning mode and the three named campuses are tied to the launch of Claude for Education.